**Where `self_hosted` and `limited` go in Managed Agents**

The values `cloud` and `self_hosted` describe an environment's kind in Claude Managed Agents (beta header `managed-agents-2026-04-01`), and they are set at `config.type`. The values `unrestricted` and `limited` describe its networking and are set at `config.networking.type`; because this is a union, the SDK types give the shape of each variant. A `packages` object completes `config`. Around it sit `name`, a string that must be supplied, an optional `description`, and `metadata` for key-value pairs. Together these make up the CreateEnvironment request body.

```json
{
  "name": "analysis-env",
  "description": "Environment for report jobs",
  "config": { "type": "cloud", "networking": { "type": "unrestricted" }, "packages": { } },
  "metadata": { "key": "value" }
}
```